**Q: Can I put `//` notes in my Claude Code settings.json so I remember why each key is there? My editor highlights them fine.**

No. Claude Code doesn't accept comments in a settings file, regardless of what your editor displays. A `settings.json` must be valid JSON with no comments. That applies to your personal `~/.claude/settings.json` and to a team's `.claude/settings.json` alike.

This version is only suitable for reading:

```jsonc
{
  // Vim keybindings in the prompt
  "editorMode": "vim"
}
```

This version is what you save:

```json
{
  "editorMode": "vim"
}
```

Be careful when copying annotated examples that have a comment above each key. Those explain the settings, so either strip the comments out or copy the comment-free version.